# What a `tool_result` block may contain

The Claude Messages API validates each `tool_result` block before it calls Claude, and it rejects a malformed block with a 400 `invalid_request_error`. The rules below concern the fields that report an outcome and the `content` that accompanies them.

## Reporting the outcome

Async tools let one call receive several results, and the `status` field says where the call stands. Its vocabulary is closed: `"running"`, `"completed"` and `"failed"`. A value such as `"error"` or `"done"` yields `Input should be 'running', 'completed' or 'failed'`.

The `is_error` field can't appear beside `status`. The presence of both fields is what the API checks, so `is_error: false` is rejected too, with `` `status` and `is_error` cannot be sent together ``. The remedy is to keep `status`, delete `is_error`, and express a failure as `"failed"`.

## Content of a failure

Two rules govern a failed result, whether it is marked by `status: "failed"` or by `is_error: true`. First, it must explain what failed: absent or empty `content` yields ``content cannot be empty if `is_error` is true``. Second, the explanation must be text alone: an image or any other block type yields ``all content must be type `text` if `is_error` is true``. Both messages mention `is_error` even when the block used `status`.

```json
{
  "type": "tool_result",
  "tool_use_id": "<id of the tool_use block>",
  "status": "failed",
  "content": [{"type": "text", "text": "Render stopped: the font file is missing."}]
}
```

## Content with `tool_reference` blocks

A result that returns `tool_reference` blocks can hold nothing else. Text, an image or a document next to them yields `cannot be mixed with other content`, and the fix is to strip those other blocks. Running and late results can't hold `tool_reference` blocks at all.